### What `managedSettings` from a helper replaces

The `managedSettings` object emitted by a Claude Code `policyHelper` executable becomes the managed settings source for the run. Claude Code reads the cross-source keys from it, doesn't merge parent settings (those an embedding host supplies), and ignores the MDM, file, and HKCU sources. Some keys are exempt, including these:

- `forceRemoteSettingsRefresh`: its startup check runs before the helper and reads any admin source.
- `enforceAnthropicSignIn`: read from the MDM policy or managed settings file.
- `inferenceIdpOidc`: read, with its gateway address, from the MDM policy or managed settings file that names the helper.